**Ending Claude's wait and handing over the output in one step**

Claude is paused on a `wait` call, and the export job that your application marked as running has just completed. One `user` message on the Claude Messages API can settle both. Answer the wait call, and add a new `tool_result` block that carries the `tool_use_id` of the original export call:

```json
{ "type": "tool_result", "tool_use_id": "toolu_01", "content": "Job 31 finished: 4 files exported." }
```

`status` is absent here because a final result doesn't need it. In the async tools feature, a block sent this way for an earlier call is called a late result.